The deferred tax asset (DTA) for a net operating loss (NOL) carryforward is calculated by the 3-statement-model skill's formula reference, in Anthropic's anthropics/financial-services repository, from the ending NOL balance and the tax rate. Its period change is classed on the cash flow statement (CF) as a non-cash benefit when the DTA rises and a non-cash expense when it falls.

```
DTA - NOL Carryforward = Ending NOL Balance × Tax Rate
ΔDTA = Current DTA - Prior DTA
  (Increase in DTA = non-cash benefit on CF)
  (Decrease in DTA = non-cash expense on CF)
```